A developer who wants to build an AI agent or a chatbot in Landbot, and then publish it, can do that work from a coding agent. The Claude Marketplace plugin meant for this job is called Landbot, after its maker, which is also named Landbot. On its marketplace page the plugin is marked "Anthropic verified".